**My Python service forwards Claude's generated files straight to another process. Can I get the contents without making a temp file first?**

Yes. The object returned by `client.files.download(...)` in the Anthropic Python SDK can give you the contents in memory. Call `read()` when you want bytes and `text()` when you want text:

```python
file_content = client.files.download("file_011CNha8iCJcU1wXNR6q4V8w")
data = file_content.read()      # bytes
# or: body = file_content.text()  # text
```

Keep the parentheses. Both names are methods, so `file_content.read` or `file_content.text` written bare refers to the method and does not hand you the contents. If you later decide you do want a copy on disk, `file_content.write_to_file("output.txt")` does that.

One limit applies to all of these: the Files API allows downloads only for files created by the code execution tool or skills, not for files you uploaded.